What starts an agent, where it works, and what it produces and how that is graded can be drawn as a chain of nodes: trigger → worker-in-environment → output and grading. Adding a run-log lane and a version rail, in a warm-light style, gives a schematic that looks like a live schema although it only describes the agent. CLAUDE.md in the anthropics/launch-your-agent repository specifies this design, rather than doc cards, for the overview page that the `launch-your-agent` Claude Code skill generates.